# Questions and answers: `CLAUDE_CODE_ENABLE_SDK_FILE_CHECKPOINTING`

File checkpointing lets the Claude Agent SDK and the Claude Code CLI restore files that an agent session modified. These questions cover the environment variable involved in non-interactive rewinds.

**Who sets the variable?**
The Agent SDK does, internally, on one condition: the session that performs the rewind has `enable_file_checkpointing` (Python) or `enableFileCheckpointing` (TypeScript) enabled. The bare CLI doesn't set it under any circumstances.

**My original SDK session had checkpointing on. Why does the resumed one report "File rewinding is not enabled"?**
What counts for this error is the session doing the rewinding. A resumed session must carry the option itself:

```python
ClaudeAgentOptions(enable_file_checkpointing=True, resume=session_id)
```

In TypeScript, the resumed query's options need `enableFileCheckpointing: true` next to `resume`.

**How do I avoid the error when I use `claude -p` directly?**
Prefix the command with the variable, then pass the session ID and the checkpoint UUID, which is the UUID of the user message marking the restore point:

```bash
CLAUDE_CODE_ENABLE_SDK_FILE_CHECKPOINTING=true claude -p --resume <session-id> --rewind-files <checkpoint-uuid>
```

**Is "No file checkpoint found for this message" the same problem?**
It is a separate error. It says that no checkpoint data exists for the UUID you supplied. One common cause is an original session that ran without checkpointing; others are a session that wasn't properly completed before the resume, and a UUID taken from a user message carrying a tool result.